**Bearer tokens on routes that take the server API key**

The bearer header is how a caller presents an OIDC token to a self-hosted Claude Managed Agents server that has single sign-on configured:

```
Authorization: Bearer <token>
```

It works on any route that accepts the server API key, the shared key that the server takes by default. When the token fails one of the server's checks, the response is `401`, and the log line containing `oidc token` states the reason.